With `CLAUDE_CODE_PROCESS_WRAPPER` set to `/opt/corp/launcher --profile cc`, Claude Code (v2.1.208 or later, not on Windows) starts its own processes through that corporate launcher and hands it two extra leading arguments. This script handles them:

```bash
#!/bin/sh
if [ "$1" = "--profile" ]; then
  profile="$2"
  shift 2
fi
# Your organization's setup for "$profile".
exec "$@"
```

It stores the profile name, `cc`, in the `profile` variable. Then `shift 2` discards both `--profile` and its value, which leaves the Claude Code command for `exec` to run.